If the reply you get back after resuming appears to lack its beginning, that is expected on a message thread (beta) in the Anthropic Ruby SDK. The resuming call, for example `send_message` with no messages, hands back just the portion of the turn that follows the earlier call's reply. Code that looks for tool calls to answer should therefore not rely on the return value alone. The first part of the turn, tool calls included, is found in `thread.messages`.